**Two products compared: a paint matcher and a museum guide on the Claude API**

An offering built on Claude can be non-promptable only if the product restricts what end customers can send, what they can see, or both. The two products below restrict what customers see, each with one of the two output-limiting guardrails.

**The paint matcher returns its own data.** A shopper describes a color, and the retailer uses structured outputs, the Claude API feature that makes a reply follow a schema. Claude returns a product ID, the retailer's code looks that ID up, and the shopper sees the catalog entry instead of free text. Two cautions apply. A schema field that accepts open text, such as a "decorating tips" string, is not a limit. A retailer with a customer-managed key should also check what the key turns off or changes, because structured outputs are affected with some models.

**The museum guide replies in sentences.** Visitors ask about exhibits and expect prose, so the museum relies on sources it controls. Claude answers only from the museum's own exhibit notes. Before a reply reaches the visitor's screen, the app uses citations, which tie a reply to supplied content, to check it against those notes.

| | Paint matcher | Museum guide |
|---|---|---|
| What the customer sees | The retailer's catalog data | Sentences checked against exhibit notes |
| Claude API feature | Structured outputs | Citations |
| Work done by the app | Looks up the returned ID | Verifies each reply before display |

The museum can't add a schema to its cited request, and the retailer can't add citations to its structured one, because citations and structured outputs can't be combined in a single request.